**Word-for-word content in the middle of a Claude Sonnet 5.5 turn**

Some mid-turn content has to reach the user exactly as written. A code snippet is one case, and a question whose answer the model needs is another. Claude Sonnet 5.5 can deliver such text during a long turn when it has a dedicated tool for messaging the user. Include that tool from the session's opening request so that `tools` (named `Tools` in the C# and Go SDKs) stays the same afterward, and tell the model to reserve it for exact text of this kind.